Integration tests at Wei's startup depend on several container images, some from Docker Hub and one from ghcr.io. She wants Claude Code to pull them inside a cloud session and isn't sure the registries are reachable.

They are, if the cloud environment has **Limited** network access with the **Allow package managers** checkbox checked, the configuration of a new environment. The default allowlist then includes Docker's hosts, among them registry-1.docker.io, auth.docker.io, hub.docker.com and download.docker.com. It also includes gcr.io and `*.gcr.io`, ghcr.io, mcr.microsoft.com and public.ecr.aws.

Wei can put the pulls in a setup script, which runs before Claude Code launches. When setup completes within roughly five minutes, the images are cached on disk for later sessions. With the unified HIPAA configuration applied, an organization should check that configuration's network rules for reachable domains.